A screenwriting tool streams replies word by word. Its developer builds a progress bar meant to grow as a long session's automatic summary is written, but the bar sits still and then jumps to full.

Nothing is broken. Threshold compaction, a beta feature of the Claude Messages API (`compact_20260112` edit, header `compact-2026-01-12`), summarizes older context into a `compaction` block, and that block streams differently from text blocks. A `content_block_start` event comes first. A single `content_block_delta` then delivers the complete summary, with no intermediate streaming. A `content_block_stop` event closes the block.

Since no partial summary arrives, there is no progress to measure. A simple busy indicator fits better: show it when `content_block_start` announces a block of type `compaction`, and clear it when the one delta or the `content_block_stop` event arrives.